**Q: My colleague says T. Rowe Price's chief investment officer sees Claude as extending the firm's existing research process. Is that accurate, and what did he say?**

Your colleague has it right. Eric Veiel, President, Co-head of Global Investments, and Chief Investment Officer at T. Rowe Price, described Claude as an extension of a research process that has served the firm's clients for nearly 90 years. "Claude lets our investment professionals cover more ground and go deeper on what matters," he said. His remarks accompanied the September 10, 2026 announcement by T. Rowe Price and Anthropic of the expansion of Claude across the firm's investment organization.